# Glossary: omission signals in local session transcripts

These terms describe responses from the Compliance API endpoint `GET /v1/compliance/apps/sessions/local/{session_id}/messages`, available to Claude Enterprise organizations (coverage of some products is in beta). A local session is one that runs on a user's machine, for example Cowork in Claude Desktop.

**Block placeholder.** A `text` block of the form `[<block type> content not shown]`, such as `[image content not shown]`. It replaces an image, a PDF, or another binary or structured block, and has `truncated` set to `true`.

**Citation omission.** The removal of citation metadata from a `text` block, as on an answer that draws on web search results. The wording survives, the citations do not, and the block carries `truncated: true`.

**File reference.** What a connector call's `input` shows when the connector text is kept in a file. The text is not returned with the call. A saved result displays just the file's path and a short preview.

**Non-text entry.** The single line `[N non-text item(s) not shown]` inside a tool result. It stands for all non-text items in that result, such as web search results or code execution output, and the tool result block is flagged `truncated: true`. The matching tool call still exposes the query or the code in its `input`.

**System prompt marker.** A user-role message reading `[system prompt content not shown]`, with `model: null`, `provenance: {"type": "synthetic_marker"}`, and `truncated: true` on its text block. It takes the place of the system prompt, which is never returned. Expect it normally once per session, and not at all in a session with no available content.

**`truncated`.** A flag on content blocks. A value of `true` does not have to mean that long text was shortened, since the omissions above set it as well.